Running a shell command twice is what Claude Code avoids when a background row goes unresponsive. A restart of a row that runs a shell command would launch that command over again, so Claude Code leaves the decision to you and doesn't restart it. You can end the row with `claude stop <id>` or with `Ctrl+X` in agent view, then dispatch the command anew if a rerun is wanted. This is the shell-command exception to the usual recovery for the "Session isn't responding" error.